**Q: The email draft looked right in the Claude chat, but once it opened in Mail on my iPhone the formatting was a bit different. Did something go wrong?**

Probably not. Your iOS apps may format content slightly differently than Claude does, so small differences between the preview in Claude for iOS and the result in Mail or another app can occur. You can always edit the content in the destination app, meaning the app where the draft opens, before you send or save it. Some features of Claude's iOS app integration may also vary based on your iOS version. If issues continue, try restarting Claude for iOS or updating to the latest version from the App Store.